**Code review: a Claude Code setup script and MCP launcher**

The pull request contained two files.

```bash
# setup.sh
export CLAUDE_CODE_OPUS_4_6_FAST_MODE_OVERRIDE=1
claude mcp list | tee mcp-servers.txt   # also approves our .mcp.json servers
```

```bash
# start-server.sh, which launches our stdio MCP server
echo "session: unknown" >&2
exec ./server
```

**The fast-mode export.** Delete it. Claude Code 2.1.154 (May 28, 2026) deprecated `CLAUDE_CODE_OPUS_4_6_FAST_MODE_OVERRIDE`, and 2.1.160 (June 2, 2026) removed it, leaving it a no-op. Anyone who wants fast mode on Opus 4.6 was directed to run `/model claude-opus-4-6[1m]` and then `/fast on`.

**The comment on `claude mcp list`.** It describes old behavior. Version 2.1.154 stopped `claude mcp list` and `claude mcp get` from auto-approving and connecting to unapproved `.mcp.json` servers when output is piped. They showed those servers as `⏸ Pending approval`. Keep the listing and drop the assumption.

**The hard-coded "unknown".** Version 2.1.154 began giving stdio MCP server subprocesses `CLAUDE_CODE_SESSION_ID` and `CLAUDECODE=1` in their environment, so the launcher can log the real value:

```bash
echo "session: $CLAUDE_CODE_SESSION_ID" >&2
```

**A missing line.** The description says the team wants telemetry to show which MCP servers and skills were used. Version 2.1.157 (May 29, 2026) added `tool_parameters` to `tool_decision` events, covering bash commands and MCP/skill names, but only when this is set:

```bash
export OTEL_LOG_TOOL_DETAILS=1
```

Add that export to `setup.sh`, and expect bash commands to appear in those events as well.